After two acquisitions, a honeypot-analytics company has one team on Amazon's cloud, one on Google's and one on Microsoft's. A developer assumes that Claude Mythos 5.1 can be reached only through Anthropic directly and starts sketching a relay server for all three teams.

Platform coverage gives no reason to build that relay, because Claude Mythos 5.1 is offered on six platforms:

- Claude API
- Amazon Bedrock
- Amazon Bedrock (bedrock-runtime)
- Claude Models on Google Cloud (Google managed)
- Claude Models on Google Cloud (Anthropic managed)
- Microsoft Foundry

Each team therefore has an option on the cloud it already uses. The condition to settle first is eligibility: Claude Mythos 5.1 is available only to organizations verified through Anthropic's verification programs, such as the Cyber Verification Program. An organization requests access by applying to the program that covers its use case.